# Code review: a paging helper for the Claude apps gateway spend-limit API

A pull request adds this Python helper to export caps, current spend, and change history from a Claude apps gateway's admin API:

```python
BASE = "/v1/organizations/spend_limits"

def next_url(path, cursor):
    return f"{BASE}{path}?limit=5000&page={cursor}"
```

**One cursor name doesn't fit all three endpoints.** Only `/effective` accepts `page`, filled with the `next_page` token from the previous response. The cap list at `/spend_limits` is ordered by creation and takes a `spl_…` ID as either `after_id` or `before_id`. For `/audit`, pass the numeric `id` of the last event on the previous page as `after_id`.

**`limit=5000` is out of range.** Page sizes run from 1 to 1000. When the parameter is omitted, `/audit` returns 100 per page, while `/spend_limits` and `/effective` return 20.

A corrected version:

```python
BASE = "/v1/organizations/spend_limits"
CURSOR_PARAM = {"": "after_id", "/effective": "page", "/audit": "after_id"}

def next_url(path, cursor):
    return f"{BASE}{path}?limit=1000&{CURSOR_PARAM[path]}={cursor}"
```

**Check the expected order of audit events.** `GET /v1/organizations/spend_limits/audit` returns the spend-limit mutation trail, which records who changed which cap along with before/after snapshots. It is sorted newest first, so the first page holds the most recent changes.

**The `page` token carries identifying data.** It contains the last row's identifying values as base64url. Because it travels in a GET query string, any proxy or load balancer in front of the gateway writes it to access logs. The same holds for `q=`, `user_ids[]=`, and the cost report's `actor_ids[]=`. Where the PII log policy is strict, scrub those parameters at the proxy or load balancer.